**Q: I'm new to Anthropic's lesson-planning skill for teachers. Its lesson file has several kinds of callout box. How do I know which to use?**

In the `k12-lesson-plan-creation` skill (GitHub repository anthropics/k12-teacher-skills), `lesson.json` is the file every lesson document is made from, and a `callout` block's `kind` follows its content. Use `special` for the one anchoring fact per artifact, which is the target standard and typically appears once. Use `student-task` for any task students do: the anchor task, an exit ticket prompt, or a practice problem shown in the plan. Use `teacher-note` for an aside the teacher reads but does not say aloud, such as "don't resolve yet", conferring moves or a watch-for.

```json
{"type": "callout", "kind": "teacher-note", "label": "…", "text": "don't resolve yet"}
```